**Q: How does commerce-agents draw a card before the model finishes its tool call?**

In anthropics/commerce-agents, a component spec with an `enrich_partial` hook renders while its arguments arrive. The request marks the tool `eager_input_streaming` (`with_eager_input` in `commerce_common/prompt_assembly.py`). The orchestrator parses the buffer with `parse_partial_json`, which leaves out a string still being written along with its key. It then calls `enrich_partial` and yields a `ui_partial` event whenever `partial_signature` changes, or on every visible change when `eager_partial_frames` is on the config. The final `ui` event carries the same `stream_id` and replaces the partial. If the input streams as text that is not JSON, it comes back to the model as an error result and the round goes on.